The founder of a small surveying company approves every recurring expense herself and asks what subscription fee comes with Anthropic's safeguards for the firm's internal field-notes assistant.

Anthropic doesn't charge for Enterprise Frontier Safeguards (EFS), in beta on Claude Platform on AWS. The spending lands with the cloud provider, which bills for storage, reads, writes, and key operations, plus any applicable network transfer. Transfer deserves attention because Anthropic reads and writes the bucket from its own regions, which can affect that cost. When the developer creates the new workspace, Anthropic's recommendation is to set its **AWS region** to `us-east-2` to avoid network transfer costs. That region isn't required, but whichever one is chosen can't be changed later.